**Q: I believe a fetched API v2 study can be saved as is in Clinical Trial Forecast, without reshaping it by hand. True?**

True. The Clinical Trial Forecast skill, in Anthropic's anthropics/life-sciences repository, saves each fetched registry record as `raw/ctgov/<NCT>.json` in the `trial_record` shape defined in `reference/schemas.json`. As an alternative to filling in the values, a sub-agent may save a fetched API v2 study object unchanged as the file's `"trial"` value, and the tools convert it. The record's `fetched_at` timestamp comes from this command, run right after the fetch:

```
date -u +%Y-%m-%dT%H:%M:%SZ
```